**`console.url carries a path`: meaning and fix**

`console.url carries a path` is logged by a self-hosted Claude Managed Agents server when the `console.url` setting has something after the host and port. The setting holds the console's address and accepts three parts at most: scheme, host, and port. For example, `https://agents.example.com:8443/console` causes the message because of `/console`, while `https://agents.example.com:8443` has no path. Delete the path and restart the server.